Penetration testers at a regional bank's in-house security group expected their Cyber Verification Program approval to follow them into the AWS account where their tooling calls Claude. The program gives approved organizations more access, yet nothing connects the approval to that account. Anthropic has no way of telling on its own that an AWS account sending requests belongs to a given organization.

A linked cloud account closes the gap. It is an AWS account, Google Cloud project, or Azure subscription that the organization has proved it administers, so that its programs can apply there. The team enters the AWS account ID in Anthropic's Verification Portal, an account admin runs a short setup, and the portal checks it. The Cyber Verification Program also has access levels, which the team turns on for each linked AWS account under **Access on linked accounts**.